When a personal Claude account joins an organization (Bring what you can is one way to make that move), is closed with Start fresh, shuts at a domain claim deadline, or is upgraded in place to a Team plan, part of the earlier spending comes back. What gets refunded is the unused usage credits, on condition that they were purchased from Anthropic directly. Any usage credits already spent are excluded and never returned.